A math teacher asks Claude a question that involves a long calculation, and he wonders whether it has anywhere to work things out before replying. Anthropic's October 2024 description of the analysis tool in Claude.ai answered that. It asked readers to think of the tool as "a built-in code sandbox," meaning a place inside Claude.ai where Claude could write and run JavaScript. Anthropic named three things Claude could do there: complex math, data analysis, and iterating on different ideas. All of this happened before Claude shared an answer, so the teacher's calculation could be run as code and reworked first. Anthropic said on November 5, 2025 that code execution capabilities were replacing the analysis tool.